**Incident review: Claude reached a host from one channel even though our workspace-level Claude Tag Bundle blocks it. Other channels were refused. Bug?**

Likely it's precedence working as designed. When several domain entries (host allow and block rules) or credentials match a request, Claude Tag puts a channel's Bundles ahead of its workspace's Bundles. A block wins only among matches at the same level, so an allow in that channel's Bundle overrides the workspace block.

Inspect the Bundles attached to that channel, then check every other Bundle if the host must stay blocked everywhere. Also find out how Claude got there, because a block entry doesn't stop some routes, such as Claude's fetch tool. The Claude Tag API for this audit is in beta and Claude Enterprise-only.